`timeFormat` is the Claude Code setting that decides how times are written in the interface. It covers the clock time at the end of each turn duration message, such as `done 6:05 PM`, and the timestamps in the transcript viewer. The key can go in any settings file: user (`~/.claude/settings.json`), project (`.claude/settings.json`), local (`.claude/settings.local.json`) or the managed settings an organization deploys. Its default is `"auto"`, and it requires Claude Code v2.1.257 or later.

```json
{
  "timeFormat": "24-hour"
}
```